# Test plan: cases that an External Storage error parser must cover

This Python helper reads a 400 response from the Admin API requests for External Storage, the customer-owned storage feature of Enterprise Frontier Safeguards (beta):

```python
def parse(body):
    details = body["error"].get("details") or {}
    return details.get("error_code"), details.get("failed_checks") or []
```

The logic that consumes its output should pass these cases.

| # | Request and response | Expected action |
| --- | --- | --- |
| 1 | Activate, no error code | Show the `message`. Anthropic refused the AWS account ID, bucket name or region (Amazon S3), or the region, project number or bucket name (Google Cloud Storage). |
| 2 | Activate, S3, `storage_verification_failed` | List each object's `check`, `role` and `message`, and activate again after all are fixed. Route `already_registered` to its own fix. |
| 3 | Activate, Google Cloud Storage, `storage_verification_failed` | Follow each `message`. Wait 10 minutes if the setup was applied again, then resend. |
| 4 | As case 3, but a `message` says to create new External Storage | Activate the new one. |
| 5 | Attach, S3, single `transcripts_support` check | Don't resend the same request. Show the `message`, which says why. |
| 6 | Attach, Google Cloud Storage, single `transcripts_support` check | Follow the `message` and resend. |
| 7 | Attach, a `transcripts_storage` check other than `transcripts_support` or `already_registered` | Fix what the `message` says and resend. |

In cases 5 to 7, assert that the script records `safeguards_storage` from the same request as unattached, since a failed check changes nothing.

Add one text-matching case. An attach or detach error saying that `inference_data_privacy` isn't a valid field should report a missing beta header. When the header was sent and the organization has access, it should direct the operator to the Anthropic account team.